**Q: I'd like to show users a friendly confirmation once the tool has run. Must I write that sentence from the raw JSON myself, or does Claude give me one?**

Claude writes it. In a single-tool, single-turn exchange on the Claude API, you send the tool's output in a `tool_result` block, the reply is a natural-language answer, and `stop_reason` changes from `"tool_use"` to `"end_turn"`. With `followup` as the response to that second request, the Python is:

```python
print(f"stop_reason: {followup.stop_reason}")
final_text = next(block for block in followup.content if block.type == "text")
print(final_text.text)
```

Anthropic's calendar example with `claude-opus-5-6` expects: "I've scheduled your 30-minute sync with Alice and Bob for Monday, March 30 at 10am." If a task needs several calls, keep running tools until `stop_reason` is no longer `"tool_use"`.